**Involving a person without holding a connection open**

A production agent may need human input, yet the application need not keep a long-lived connection for it. Claude Managed Agents handles this with a webhook pattern built on `session.status_idled`. Related production topics are MCP credentials backed by a vault, a `session.budget_reached` webhook, residency through `inference_geo` pinning, and the resource lifecycle CRUD verbs. All of them appear in the April 2026 Claude Cookbook entry "Managed Agents tutorial: production setup".